# Pre-launch checklist for shipping Claude message threads on more than one platform

Teams that call Claude through several providers should run these checks before enabling message threads, the Messages API feature in which the server holds a conversation briefly and each later request sends only new messages plus the previous response `id`.

1. **Confirm that the platform is covered.** Four platforms offer message threads through the Messages API: the Claude API, Claude Platform on AWS, Claude Models on Google Cloud (Anthropic managed), and Microsoft Foundry. The status is beta on all four.

2. **Treat the feature as beta for every model.** No supported model has message threads outside beta. That holds for newer models such as `claude-fable-5-2` and `claude-sonnet-5-6` and for older ones such as `claude-opus-4-5-20251101`.

3. **Attach the header.** Requests that use a thread require the beta header `message-threads-2026-08-12`. Check that the client code for each platform sets this exact value on create requests and on continue requests.

4. **Check the organization's HIPAA setting.** Message threads are not eligible for HIPAA, and they are likewise not eligible for zero data retention (ZDR). Organizations with HIPAA readiness enabled are not supported. A 400 error with the code `thread_unsupported_request` and the `unsupported` value `hipaa` points to that setting.

5. **Keep a path that works without a thread.** When the error lists an `unsupported` value that the client does not recognize, send the full conversation without `thread`. When a continue request returns a 404 with `thread_not_found`, replay the full conversation in a new create request.